**`client.Beta.Messages.ToolRunner` in the Claude C# SDK**

`client.Beta.Messages.ToolRunner` creates the tool runner, a beta helper that runs tools when Claude calls them and manages the conversation state. Its first argument is a `MessageCreateParams` with the model, token limit and messages. The second is a separate list of runnable tools. In the code below, `getWeatherTool` and `calculateSumTool` are `BetaRunnableTool` objects defined earlier, and `await foreach` yields the messages.

```csharp
var client = new AnthropicClient();

var runner = client.Beta.Messages.ToolRunner(
    new MessageCreateParams
    {
        Model = Model.ClaudeOpus5_6,
        MaxTokens = 1024,
        Messages =
        [
            new BetaUserMessageParam
            {
                Content = "What's the weather like in Paris? Also, what's 15 + 27?",
            },
        ],
    },
    [getWeatherTool, calculateSumTool]
);

await foreach (var message in runner)
{
    Console.WriteLine(message);
}
```